**Q: Legacy ZDR org. What exactly do I select when creating the EFS workspace, and what if the console stalls partway?**

On Claude Platform on AWS, the Claude Console won't let you select the **Enterprise Frontier Safeguards** card for an existing workspace on **Legacy ZDR** (Legacy Zero Data Retention), so Enterprise Frontier Safeguards (EFS, in beta) needs a new workspace. Before creating it, add your bucket and check that it passes **Test setup**. Then, on the Workspaces page (https://platform.claude.com/settings/workspaces), create the workspace, select the **Enterprise Frontier Safeguards** card, and choose your bucket under both storage settings. Contact your Anthropic account team if the card or the bucket can't be selected, or if the Claude Console doesn't finish creating the workspace.